# Briefing for Accountants: Reading a Xero Close Packet

A client who uses Anthropic's Small Business plugin may hand over a close packet prepared with its month-end-prep skill. Four conventions in the skill's Xero instructions shape what that packet and the surrounding close look like.

**Amounts name their currency.** The skill tells Claude to write each amount with the organisation's currency code, as in `AUD 12,400`, and never with `$`. The code reflects the organisation's base currency. The rule is kept in the plugin's `shared/currency-and-locale.md`.

**Thresholds follow the same currency.** The close applies thresholds of 0.50, 0.01 and 25. These are amounts in the base currency, so for an AUD organisation they mean AUD 0.50, AUD 0.01 and AUD 25.

**The unreconciled count may be absent.** For Xero, the "Needs attention" row of the summary carries the number of bank lines still unreconciled at month end, meaning money that moved without being matched to a bill, invoice, or spend/receive transaction. When no Xero connection works and the close runs from exports, the Account Transactions report acts as the register, and unreconciled lines do not show up in it. Claude is told either to obtain the count from the owner, who can read it from Xero's bank reconciliation screen, or to state in the packet that it was not available.

**The tax-prep offer depends on location.** Step 9 of the close offers `/tax-prep` to US businesses only. The organisation's details (base currency, country and financial year end) settle whether the offer appears, so a client outside the US is not meant to see it.

The plugin states that it does not provide financial, tax, legal, or HR advice, and that its outputs should be reviewed by the owner and, where appropriate, a qualified professional.